A tour operator who works mostly in a language other than English wonders whether a tool that turns plain descriptions into apps will handle her language and produce code good enough to run. Anthropic's case study on ChatAndBuild, a no-code app development platform, addresses both points. It reports that ChatAndBuild, using Claude, helped users build 100+ AI applications daily across 40+ languages, with production-quality code generation. On ChatAndBuild, the user describes the application in natural language and needs no coding experience. The case study does not name the Claude model version behind these results, and it does not list the 40+ languages, so the tour operator would still need to check whether hers is among them.